Data that sits next to an event is not the event. If the period covered by a dataset leaves the event out, that dataset is not evidence about it, and a skill should not reason from the neighbouring records as though they were the event. Anthropic's Claude for Manufacturing plugin gives its skills this rule in `absent-is-not-zero.md`, the guidance file shared across the plugin, as one of its points on time.